**`client.beta` and endpoint-specific headers**

`client.beta`, the Claude SDK namespace for beta calls, adds endpoint-specific beta headers automatically. These are the `anthropic-beta` values required on every request by the Claude API's beta endpoints for Claude Managed Agents, MCP tunnels and memory stores. The SDK picks the correct value for each endpoint, so developers supply these headers only in raw HTTP requests. The namespace is `client.Beta` in C# and Go, `client.beta()` in Java and Rust, and `$client->beta` in PHP.